With Workload Identity Federation, a CI job authenticates to the Claude API without keeping a stored API key, and it is the recommended method for running `ant apply`, the `ant` CLI command that creates and updates API resources from files. The federated identity has one hard requirement: it must reach the organization and workspace recorded in `claude-lock.json`, the lockfile that tracks the managed resources. If the credentials resolve to a different organization or a different workspace, `ant apply` refuses them.